**Q: I load files in openpyxl with `data_only=True` so I can see the numbers. I figure it's just a viewing option, so saving afterward is harmless. Any catch?**

There is a serious one. The xlsx skill in the excel-demo of anthropics/claude-agent-sdk-demos recommends `data_only=True` for reading calculated values:

```python
from openpyxl import load_workbook

wb = load_workbook('file.xlsx', data_only=True)
```

It also warns that if a workbook opened this way is saved, its formulas are replaced with values and are permanently lost. For edits that must keep formulas, the skill's pattern loads the file without that option, as in `load_workbook('existing.xlsx')`, and then runs its `recalc.py` script on the saved file to update the calculated values.